Priyanka is a computer science student whose final project is a Windows program that joins a video call and works with its raw picture and sound. She learns best from a working example, and her supervisor also wants her to cite the vendor's own documentation.

Both needs are met by links in the `video-sdk/windows` skill, which is part of the partner-built Zoom plugin in Anthropic's knowledge-work-plugins repository and covers the Zoom Video SDK for Windows. For official documentation, the skill points to Zoom's developer site at https://developers.zoom.us/docs/video-sdk/windows/. For sample code, it points to the GitHub repository `zoom/videosdk-windows-rawdata-sample`, found at https://github.com/zoom/videosdk-windows-rawdata-sample.

Priyanka can cite the first address in her report and study the second for code. The repository's name refers to raw data, and raw audio/video capture (PCM, YUV I420) is one of the SDK features that the skill lists.